**Read-only `CARGO_HOME` in srt on Windows**

With `CARGO_HOME` set to the user's real cargo directory, which is read-only inside the Anthropic Sandbox Runtime's Windows alpha, cargo can build from what is already cached there using `--offline`. It cannot add to the registry cache or install binaries from within the sandbox. The project's README calls this the intended trade: cargo downloads through the Windows TLS stack, which does not work under the sandbox token, so an empty writable cache in the sandbox account's own profile would be no better.